**Per-server tool cap in Claude Code**

A fixed per-server tool cap doesn't exist in Claude Code: it sets no maximum on the number of tools that one Model Context Protocol (MCP) server may expose. What limits the count in practice is the context window budget. Tool search, which defers tool definitions until Claude needs them, keeps MCP's share of that budget low.